Escalating from a bot to live support with a handoff payload, in a cross-team support flow, is one of five high-level Zoom Virtual Agent scenarios. Another syncs a knowledge base from external systems using a custom API connector. A third handles external URLs under a policy of system browser versus in-app browser. The remaining two are mobile app WebView chat with a native close/handoff bridge and a website campaign launcher with contextual customer attributes. All five are listed by the partner-built Zoom plugin for Claude, in anthropics/knowledge-work-plugins, in its `build-zoom-virtual-agent` skill.